The Pigment plugin, which analyzes business data and builds planning models in a Pigment workspace, holds the Verified developer tier in the Claude marketplace. That tier means the plugin comes from a developer whose identity Anthropic has verified. The marketplace files Pigment under two categories, Data and Databases.